# Decision guide: which credential calls the Compliance API?

Requests to `/v1/compliance/*` need a credential chosen by platform and by the data you want.

**Are you on Claude Models on Google Cloud (Anthropic managed) or Claude Platform on AWS?** Authenticate with that platform's credentials. A key is not used there.

**Do you need everything the Compliance API offers?** Full access means the Activity Feed (the log of who did what and when) together with chats, files, projects, sessions, users, organization metadata, and organization settings. It takes a Compliance Access Key, which the primary owner or an organization owner creates in claude.ai.

**Is the Activity Feed what you are after?** Have an organization admin create a Console Admin API key in Claude Console. Confirm beforehand that the Compliance API is enabled for the organization, since only a key created in that state carries `read:compliance_activities`.

**Does your organization stand alone, with no parent?** A Compliance Access Key is not an option for a standalone Claude Console organization, and so the content endpoints are unavailable to it.

**Were you hoping to reuse the key that already calls Claude models?** It will not work, because a regular Claude API key authenticates model calls only.

| Key | Prefix | Works on `/v1/compliance/*`? |
| --- | --- | --- |
| Claude API key | `sk-ant-api03-...` | No |
| Compliance Access Key | `sk-ant-api01-...` | Yes |
| Admin API key | `sk-ant-admin01-...` | Yes |

The first two prefixes differ only in their digits, `03` against `01`, so read them carefully when a stored key is rejected.